Anthropic's AI for Science Program handles multi-researcher programs through one shared account. Anthropic recommends setting up a single account to represent the entire research program and submitting an application through the application form. If it is approved, the free API credits are allocated to a single organization ID. The program can then distribute credits flexibly among its researchers, add or remove collaborators as needed, monitor usage across the team, and ensure compliance with Anthropic's policies.